Ports 8001, 3001 and 3101 belong to the API, the storefront and the merchant portal of ACME Travel, the travel demo in Anthropic's anthropics/commerce-agents repository. Getting the storefront and the portal together over one API takes a single command:

```bash
python scripts/run_demo.py travel --all
```

Swapping `--all` for `--merchant` gives the API plus the portal. Leaving the flag off, as in `python scripts/run_demo.py travel`, gives the API plus the storefront.